A global npm config that points somewhere other than the public registry does not change how liteparse installs for the Claude for Healthcare plugin, because an `.npmrc` file pins the public npm registry. To see which liteparse copy is in use, a user can read the `extractor` value, which names the location that was found among `$LITEPARSE_PATH`, the local `node_modules`, and a `lit` command on the PATH. Both behaviors belong to the documents server that powers Anthropic's Contract Reasoning skill.